Long-running design discussions are the core of a kitchen remodeling assistant, where a customer may return weeks later to pick up a saved chat. The company holds two separate, unlinked API accounts, and its workers grab whichever key is next in rotation when resuming a chat with Claude Haiku 5.5.

Saved assistant turns can contain thinking blocks, the content blocks of type `thinking` that carry the model's reasoning. Thinking blocks from Claude Haiku 5.5 work only in the account that produced them or in an account linked to it. A resumed chat sent with the other key succeeds, but the API drops those blocks before the model receives them.

The fix is to replay each stored conversation through the account that produced it. The developer saves an account label beside every chat and picks the matching key on resume.